Tomás maintains a gardening app whose forms are validated with Valibot. He wants Claude to fetch local weather before giving planting advice, and he is unsure how to hand a Valibot object to a tool definition.

The beta helper `betaStandardSchemaTool` in the Anthropic TypeScript SDK accepts schemas from libraries that implement Standard Schema, Valibot among them. Tomás imports Valibot as `v`, imports `toStandardJsonSchema` from `@valibot/to-json-schema`, and wraps his `v.object(...)` in that function before assigning it to `inputSchema`. The tool's `name`, `description` and `run` sit beside it.

```ts
import { betaStandardSchemaTool } from '@anthropic-ai/sdk/helpers/beta/standard-schema';
import * as v from 'valibot';
import { toStandardJsonSchema } from '@valibot/to-json-schema';

const weatherTool = betaStandardSchemaTool({
  name: 'get_weather',
  inputSchema: toStandardJsonSchema(
    v.object({
      location: v.pipe(v.string(), v.description('The city and state, e.g. San Francisco, CA')),
      unit: v.optional(v.picklist(['celsius', 'fahrenheit']), 'fahrenheit'),
    }),
  ),
  description: 'Get the current weather in a given location',
  run: async (input) => {
    return `The weather in ${input.location} is ${input.unit === 'celsius' ? '22°C' : '72°F'}`;
  },
});
```